To record why each response in a Claude API message batch stopped, PHP code steps from the result entry to its `result`, from there to the `message`, and finally to the stop reason. Only entries whose type is `'succeeded'` should be read this way. The Claude PHP SDK spells the last property in camelCase, which makes the complete expression `$entry->result->message->stopReason`.

```php
$reasons = [];
foreach ($client->messages->batches->resultsStream($batch->id) as $entry) {
    if ($entry->result->type !== 'succeeded') {
        continue;
    }
    $reasons[$entry->customID] = $entry->result->message->stopReason;
}
```